The filters `speeds[]` and `inference_geos[]` each accept a short, fixed set of values on `/v1/organizations/usage_report/messages`:

```text
speeds[]           standard, fast
inference_geos[]   global, us, not_available
```

The first narrows the report by speed (standard or fast mode), and the second narrows it by data residency geo. `not_available` targets models released before February 2026, which don't support the `inference_geo` request parameter. Both filters belong to the usage endpoint of Claude Platform's legacy Usage and Cost API for Claude Console organizations.